**Briefing: what Run 2 exposed in the Claude Code Migration Kit**

Anthropic's Claude Code Migration Kit (GitHub repository anthropics/code-migration-kit-with-claude-code) is a set of prompts, templates and scripts for large language migrations with Claude Code. Its RUN-NOTES.md records the test runs done before publication. Run 2, on 2026-06-11, ported tinyexpr, a C expression parser of about 730 lines, to Rust. It also produced 13 findings about the kit itself, and the notes say all of them have since been fixed.

*Missing guardrails.* The file `.claude/settings.json` was never installed, and no step checked for it. The whole run went ahead with its guardrails silently absent. Prompts 03 and 04 now verify the file and will not fan out to parallel agents without it.

*A shared file under contention.* Five inventory classifiers working in parallel all wrote to one TSV file. One of them stalled partway through an append, and it fell to the user to notice. The kit switched to shard-then-merge, backed by mechanical `wc -l` receipts and a self-healing progress invariant.

*No defined finish.* Step 6 lacked a done-gate, meaning a stated condition for calling the step complete. BUG(port) markers, which flag upstream defects deliberately reproduced in the port, had no process for the period after parity. The kit defined the done-gate and added `prompts/06-post-parity.md`.

*An unplanned test that passed.* A workstation security policy on freshly built binaries forced the repository to be relocated mid-run. A brand-new session picked up at "Step 5, one failing test" using only the state on disk. The notes treat this as proof of the kit's resume thesis, under harsher conditions than anyone had planned.